# The `report:read:` scope family for Zoom Meeting reports

`report:read:<resource>` is the shape of every granular OAuth scope in the Zoom Meeting Reports table of `granular-scopes.md`, the reference bundled with the partner-built Zoom plugin for Claude in anthropics/knowledge-work-plugins. All of these are read scopes. Each is listed with an `:admin` suffix and with a `:master` suffix, and none is listed without a suffix. Telephone reports give a typical pair:

```
report:read:telephone:admin
report:read:telephone:master
```